Before an answer drawn from the web reaches an end user's screen, check whether your application changed it. For output of the Claude API's web search tool that has been reprocessed, blended with material of your own or otherwise modified, consult your legal team and show source credits as appropriate on that basis. For output shown as it came from the API, crediting the original source is required. The data for those credits comes in the `citations` array on the response's `text` blocks.